A researcher studying how banks learn to connect several AI systems safely asked whether any bank was working on the question directly with a model developer. N26 was, according to Anthropic's customer story about the fully licensed digital bank. The story says N26 and Anthropic were partnering closely to exchange best practices on AI development. The topics included multi-agent approaches and secure practices around two things: Model Context Protocol (MCP) and agent-to-agent communication. The setting named for those secure practices was highly regulated sectors, a description the story also applies to banking. The researcher recorded it as an ongoing exchange between the two companies, part of a partnership that followed N26's start with Claude in 2024.